**Declared icon for an MCP App entry point**

An icon that the developer declares for an MCP App can be shown by Claude in two places when the app has a global entry point, the tool mark that lets people open it without asking Claude. One is the app's tile on the Artifacts page. The other is over the open view, which is the rendered instance of the app's UI.